The campaign-plan skill in Anthropic's marketing plugin (GitHub repository anthropics/knowledge-work-plugins) includes production timeline benchmarks, which are estimates of how long each kind of content takes to make. A blog post is put at 3-5 business days, covering research, draft, review and publish. An email campaign is put at 2-3 business days for copy, design, test and send. Social media posts are the quickest of these three at 1-2 business days, spent on drafting, design and scheduling.